Reviewing a colleague's pull request, Hannah sees a Dockerfile that installs Claude Code and leaves it free to update itself inside the running container. She wants to know whether to flag it.

She should. The image is for the self-hosted Agent Proxy (public beta), the proxy that Claude Code runners and their sessions go through, and its Kubernetes pod must have Claude Code auto-update turned off. There are two accepted ways to do it:

- Turn it off in the image's settings file for the proxy's user.
- Set the `DISABLE_AUTOUPDATER` variable in the container's environment.

Anthropic's example Dockerfile takes the second route with one line:

```dockerfile
ENV DISABLE_AUTOUPDATER=1
```

Either option meets the requirement. Hannah asks her colleague to add the line, and also checks that the image has Claude Code v2.1.352 or later, which the proxy's image requires.